Before a staff meeting, Daniel, who manages operations at a small accounting firm, needs a one-minute explanation of the security model that his IT provider keeps recommending. He wants the core idea and its main rules.

The model is Zero Trust. As Anthropic's guide on Zero Trust for AI agents describes it, Zero Trust replaces perimeter-based security with a simple premise: "trust nothing, verify everything, assume breach has already occurred."

Three principles define the framework. "Never trust and always verify" means that every access request is authenticated and authorized regardless of origin. "Assume breach" means designing systems with the expectation that compromise will occur and limiting the damage an attacker can cause. "Least privilege" means granting only the minimum access necessary for a specific task. Daniel can state the premise and then name those three principles.